The X Content Intelligence plugin for Claude includes two skills, named x-content-generator and x-insights. The first, x-content-generator, generates X (Twitter) content based on community insights and trends. The second, x-insights, scrapes and analyzes X content for insights. Both appear under "What's included" on the plugin's Claude marketplace listing.